**Scope of the 2026-10-08 example run**

The 2026-10-08 example run in Anthropic's `anthropics/single-agent-loop-kit` made just one change to the Tamberwick Home support desk: the returns fold, which folded the returns subagent into the main agent. The remaining items on the plan's worklist were not run, and neither was `single_loop/`, the version of the agent written as a single loop. The as-tool change was run later, on its own, and is recorded in `as-tool/`.